**Our tool runner used to summarize long conversations by itself. What happened to that in API version `2026-10-21`?**

That feature was client-side compaction, and the move to Claude API version `2026-10-21` removes it from the tool runner in two SDKs: TypeScript and Ruby. Compaction means replacing a long conversation with a summary. In the client-side design, the SDK produced that summary by sending an extra request from your program.

Its replacement is server-side compaction, where the summarizing happens inside the Claude API and the client makes no additional request for it. In either SDK, you turn it on by giving the tool runner the `compact-2026-01-12` beta and a `compact_20260112` edit under `context_management`.